**Where to route git, GitHub, secrets and new commands**

A developer changing Anthropic's riv2025-long-horizon-coding-agent-demo repository, the archived Long-Horizon Coding Agent Demo, has one designated place for each common job. Fetching anything from Secrets Manager means calling `get_secret()` in `bedrock_entrypoint.py`. Talking to the GitHub API means going through `GitHubIssueManager` in `src/github_integration.py`. Git work belongs to `GitManager` in `src/git_manager.py`, not to raw subprocess calls. Permitting a new shell command means adding it to the canonical allowlist, `ALLOWED_BASH_COMMANDS` in `src/config.py`. These rules come from the project's onboarding guide.